**Q: Purple fading into white again! I keep getting that hero section. How would an expert word the color guidance for Claude Opus 4.6?**

Anthropic's sample `<frontend_aesthetics>` system prompt calls out that exact look: among the things to avoid, it lists clichéd color schemes, "particularly purple gradients on white backgrounds." It pairs the prohibition with positive direction:

```text
- Color & Theme: Commit to a cohesive aesthetic. Use CSS variables for consistency.
Dominant colors with sharp accents outperform timid, evenly-distributed palettes. Draw
from IDE themes and cultural aesthetics for inspiration.
```

Four requests are packed in there. Claude should settle on one coherent look, keep it consistent through CSS variables, let a dominant color lead with sharp accents instead of spreading several colors evenly, and borrow ideas from code editor (IDE) themes and cultural aesthetics. Include both the avoid line and this bullet in your system prompt.